**A self-hosted Agent Proxy's own calls to Anthropic**

Besides carrying sessions' traffic, a Claude Tag self-hosted Agent Proxy (public beta, run in your own network) calls the Anthropic API on its own behalf. It gets short-lived tokens using its Agent Proxy key, and it gets Anthropic API tokens for runners and sessions. It sends a heartbeat about every 30 seconds with details such as a random ID and its version. It also fetches the certificate authority (CA) certificate for the GitHub relay. The running proxy sends no telemetry and calls no other Anthropic address for itself.